# Why GET and DELETE on `/mcp` return 405

A GET or DELETE sent to `/mcp` on the JavaScript MCP Apps quickstart server is answered with status 405, since all MCP messages come in as POSTs. Each POST calls `buildServer()` for a new server, and no session is kept. Giving the server an MCP App, an interactive UI shown in a Claude conversation, requires no edits here, so the code under `buildServer()` carries over from the first quickstart. This setup is stateless Streamable HTTP, created with `new StreamableHTTPServerTransport({ sessionIdGenerator: undefined })`. `app` below is the Express app.

```js
const notAllowed = (req, res) => res.status(405).json({ jsonrpc: '2.0', error: { code: -32000, message: 'Method not allowed.' }, id: null });
app.get('/mcp', notAllowed);
app.delete('/mcp', notAllowed);
```